A PHP developer who inspects the JSON schema sent for a structured output request may find that a numeric range or string length limit is gone as a schema keyword and appears in the field's description instead. The Anthropic PHP SDK does this on purpose and still checks the response against the limit. It applies to `minimum`, `maximum`, `multipleOf`, `minLength` and `maxLength` on the `#[Constrained]` attribute, as in `#[Constrained(description: 'Age in years', minimum: 0, maximum: 150)]`. These five are known as SDK-validated constraints, as opposed to API-enforced ones.